Dispatching a tool call safely depends on two things: the tool name must refer to a real tool, and the arguments must fit its schema. The Claude API can guarantee both. The `name` always comes from the provided tools or server tools, and the `input` strictly follows the `input_schema`. Both hold on the condition that the response's stop reason is `tool_use`, and they come from strict tool use, set with `strict: true` on the tool definition.